**I assumed the Superhuman Docs plugin for Claude could only read what's written in my docs. Is reading the only content tool it has?**

No, reading is one of four. The plugin's Claude marketplace listing shows these content tools: `content_read`, `content_modify`, `content_duplicate` and `content_image_upload`. Going by their names, one reads content, one modifies it, one duplicates it and one uploads images, so three of the four do something other than read. The listing's description points the same way, since it says the plugin can create new docs and tables and update existing tables and charts. The content tools sit alongside separate document, page and table tools in a list of 24.